Escape room owners who try a booking-page builder say the same thing: the haunted asylum and the pirate ship came out looking like one template. The builder calls Claude Opus 4.5 with a system prompt that covers only functionality.

Claude Opus 4.5 and Claude Opus 4.6 build complex, real-world web applications with strong frontend design. Without guidance, though, models can default to generic patterns, a look that users call "AI slop." Anthropic offers a sample system prompt snippet in `<frontend_aesthetics>` tags to encourage better results. It opens like this:

```text
You tend to converge toward generic, "on distribution" outputs. In frontend design, this
creates what users call the "AI slop" aesthetic. Avoid this: make creative, distinctive
frontends that surprise and delight.
```

The rest of the snippet gives direction on typography, color and theme, motion and backgrounds, then lists patterns to avoid. The developer adds it to the system prompt beside the existing instructions.